Priya maintains a Node.js artifact service on her company's network. Claude Code sessions running on the company's own machines call it, and she has been trusting a shared password pasted into scripts.

Those sessions run in a Claude Code self-hosted environment (public beta on Team and Enterprise plans), and each one receives an Anthropic-signed JWT in `CLAUDE_CODE_SESSION_ACCESS_TOKEN`. Her service can verify it with the `jose` library, which handles key fetching, caching and `kid` selection. The audience is her `ccpool_...` environment ID.

```typescript
import { createRemoteJWKSet, jwtVerify } from "jose";

const JWKS = createRemoteJWKSet(
  new URL("https://api.anthropic.com/v1/code/.well-known/jwks.json")
);
const PREFIX = "sk-ant-cc-";
const EXPECTED_POOL_ID = "ccpool_...";

export async function verifySessionToken(raw: string) {
  if (!raw.startsWith(PREFIX)) {
    throw new Error("not a self-hosted runner session token");
  }
  const jwt = raw.slice(PREFIX.length);

  const { payload } = await jwtVerify(jwt, JWKS, {
    issuer: "ccr",
    audience: EXPECTED_POOL_ID,
    algorithms: ["ES256", "ES384", "ES512"],
  });

  if (payload["ccr:role"] !== "session_worker") {
    throw new Error("token is not a session_worker token");
  }
  return payload;
}
```

By default, a session behind a self-hosted Agent Proxy gets a token that works only through the proxy, so verification requires registering the runner directly.